**Q: I figured that as long as the math is right, a comps sheet meets the bar in Anthropic's comps-analysis skill, and extra metrics can't hurt. True?**

Not true on either count. The comps-analysis skill in Anthropic's financial-services repository lists several mistakes in comparable company analyses that have nothing to do with arithmetic, and one of them is including too many metrics without clear purpose. Another scope error is including non-comparable companies, meaning ones with different business models. On documentation, it warns against hard-coded inputs that lack a cell comment citing where the number came from or explaining the assumption, against missing hyperlinks to SEC filings or data sources when they are available, and against using outdated data without disclosure.